**Where raw Zoom video frames are delivered**

After a raw video subscription succeeds in the Zoom Meeting SDK for Windows, each frame is passed as a `YUVRawDataI420*` to a callback named `onRawDataFrameReceived`. The example in the partner-built Zoom plugin's zoom-meeting-sdk-windows skill implements it next to two companion callbacks, one taking a `RawDataStatus` and one for the renderer's destruction. All three are overrides in a class derived from `IZoomSDKRendererDelegate`.

```cpp
void onRawDataFrameReceived(YUVRawDataI420* data) override;
void onRawDataStatusChanged(RawDataStatus status) override;
void onRendererBeDestroyed() override;
```